A developer for an outdoor events company wants her Claude assistant on Vertex AI to report current conditions at a venue. She has a weather service to query, but she is unsure what the Python code around it should look like, especially when no place name arrives.

The Claude Academy course on Claude with Google Cloud's Vertex AI shows an example tool function, `get_weather`. A tool function is a plain Python function that is executed when Claude determines it needs extra information. `get_weather` raises a `ValueError` if the location is empty. Otherwise it calls a weather API and returns JSON.

That order illustrates two best practices: validating inputs and giving clear error messages. The empty location is caught before the weather API is called, and because Claude sees the exact error message, it might try again with a proper location value.